`liveArtifactsEnabled`, `artifactsClaudeEnabled` and `artifactsConnectorsEnabled` are administrator keys for live artifacts, the interactive pages that Claude saves on the device in Claude Desktop on third-party (3P). Setting `liveArtifactsEnabled` to `false` turns live artifacts off. With `artifactsClaudeEnabled` at `false`, they can't ask Claude, and with `artifactsConnectorsEnabled` at `false`, they can't call users' connectors. These last two keys require version 19.9903.0 or later. In version 20.10192.0 or later, `artifactsConnectorsEnabled` set to `false` also stops users from sending designs to other apps.